**Q: Every click my Claude computer use agent makes lands a bit up and to the left of the button. It's always the same direction. Is the model just bad at aiming?**

A steady offset in one direction usually points to your code. With the computer use tool, Claude gives coordinates in the pixel space of the screenshots you sent back. If those screenshots were resized and you click the raw numbers on a display of another size, every click shifts. Multiply each coordinate by screen size divided by screenshot size first:

```python
def to_screen(x, y, screen_w, screen_h, shot_w, shot_h):
    return x * screen_w / shot_w, y * screen_h / shot_h
```

On a macOS Retina display, also allow for the device pixel ratio of 2: halve Claude's coordinates, or downscale the screenshot by 2x before sending it.